**Design note: what prompts Claude Tag to act**

Claude Tag is Claude working in Slack, where it carries out tasks in threads. Several kinds of input reach it, and they differ in what they set in motion.

*A mention.* Writing `@Claude` guarantees a response. A mention placed in the middle of a thread also delivers the root message and the earlier replies, which gives Claude the context of the discussion so far.

*A message without a mention.* Claude may respond when it judges that a reply is warranted, but in a channel nothing guarantees it. After it has been mentioned in a thread, it follows the remainder of that thread and may answer with no further tag.

*An edit.* Changing a message after sending it does reach Claude: every edit sends a note containing the text before and after the change. An edit never starts a new task on its own, however. Someone who asked for March figures and meant April should state the correction in a new reply in the thread to be sure it is picked up.

*A command.* A command is an exact word beginning with `!`, and it runs a fixed action. `!restart`, for example, is for a stuck session.

*A routine.* A routine has Claude run a task on its own schedule, and it is meant for a task that already works.

In practice, a new request in a channel gets a mention, a correction goes in a reply, a stuck session gets `!restart`, and proven work that recurs becomes a routine.